**Subtract removed messages, not the summary**

After your code replaces early messages with a summary, the conversation has two parts: what was removed and what you still send. The server counts the second part on its own, summary included, so your arithmetic should cover only the first. Add up the usage of every message removed so far and take it from the budget's `total`. The result is the `remaining` value of `task_budget`, the advisory token allowance for an agentic loop. This Claude API beta (header `task-budgets-2026-03-13`) supports models including `claude-sonnet-5-6`.